# Change ticket: take one workspace off its customer-owned EFS bucket

**Platform:** Claude Platform Admin API, Python SDK
**Feature:** Enterprise Frontier Safeguards (EFS), beta, with a customer-owned Amazon S3 bucket
**Scope:** step 1 of 4. The full sequence is to detach from each workspace, keep the bucket while it drains, delete its External Storage (Anthropic's record of the bucket), and remove Anthropic's access last.

## Pre-checks

- List which storage fields name the bucket. There are two candidates, `inference_data_privacy.safeguards_storage` and `inference_data_privacy.transcripts_storage`. In this workspace both do, so both change to type `internal` in a single request.
- Read the organization's policy. This workspace keeps Sealed Safety Data, so a policy that requires customer-owned storage, or requires Anthropic Human Review to be off, causes a `workspace_policy_violation` refusal. Such a policy has to be changed before the request goes out.

## Change

```python
import anthropic

client = anthropic.Anthropic()

workspace = client.beta.organization.workspaces.update(
    "wrkspc_01JwQvzr7rXLA5AGx3HKfFUJ",
    inference_data_privacy={
        "safeguards_storage": {"type": "internal"},
        "transcripts_storage": {"type": "internal"},
        "human_review": {"type": "enabled"},
    },
    betas=["efs-2026-10-01"],
)
```

The `human_review` entry is deliberate. Anthropic might refuse a detach that would leave Anthropic Human Review off, and type `enabled` switches it back on.

## Expected effects

The workspace leaves EFS because `safeguards_storage` is now `internal`. A detach, like an attach, takes effect after a delay. From that point, the workspace's new Sealed Safety Data goes to Anthropic-managed storage, unless the workspace returns to Legacy Zero Data Retention (ZDR).

## Out of scope

This ticket doesn't delete the bucket, the External Storage, or any IAM role. Those stay as they are until their own steps come up.